**Worked example: following three failures through the Anthropic Python SDK**

Where an exception ends up in `anthropic-sdk-python` depends on its class. These three cases apply the rules in the repository's CLAUDE.md.

*Case one: a credential provider fails during a request.* Suppose the provider raises a plain Python exception. The send loop wraps any exception that does not derive from `AnthropicError` as `APIConnectionError`, and that error gets retried. `APIConnectionError` is one of the two classes in `_exceptions.py` that cover transport failures, with `APITimeoutError` the other. The guide therefore requires that anything raised in flight, whether by credential providers, auth flows, middleware or transports, derive from `AnthropicError`, the root of the hierarchy. The hierarchy has an explicit way to ask for another attempt: raising `RetryableError` opts a request into the retry policy. It also holds `APIStatusError`, which has a subclass for each status and reads `.type` from the response body.

*Case two: a tool meets a failure it expects.* The tool raises `ToolError`. The tool runner passes it on to the model as an `is_error` result.

*Case three: a caller passes two parameters that conflict.* The helper raises an exception instead of issuing a warning, because a warning is easy to miss. It does not do both, since the guide says to warn only when the code is not also raising. If the helper runs several checks on its arguments, each failed check has a message of its own, and the message includes the actual value or type so that the reader can tell which check failed.